**The shared principle behind preserved-thinking fixes**

The append-only principle governs every fix that adapts a Claude API harness (the code that assembles requests) to preserved thinking. On models with that feature, such as Claude Fable 5.2, a `thinking` block's `signature` records the conversation before it, so rewriting that history invalidates the block. The principle treats the transcript as the source of truth: whatever the model must learn later goes at the tail, and the head is never rewritten. Accidental edits are deleted. Deliberate edits are recast in append-only shapes, which Anthropic's own agent products also use.